A calendar reminder is all that tells Ingrid when to recheck the permissions for her bakery chain's supplier-ordering agents. She would rather tie the checks to events. Her agents run on self-hosted Claude Managed Agents, and a Keycloak realm accepts the workload authorization grants that the deployment signs. Three events call for repeating the realm's tests:

| Event | What to do |
| --- | --- |
| A test fails | Fix that check, then repeat every test |
| Any upgrade | Repeat the tests while no agent works |
| A change to roles | Repeat the role removal test |

The role removal test takes only one role at a time off the test agent's user and calls a tool that needs it. The session's deployment log must have `did not accept`. After any round, Ingrid deletes the test agent's user, because whoever can start its sessions has every scope.